Once an application has executed a tool that Claude requested through the Claude API, the output has to travel back and be tied to the right request. Every request arrives as a `tool_use` block with its own unique `id`, so the application copies that value into a field named `tool_use_id` and puts the output in `content`. The block holding both fields has the type `tool_result`. This Python snippet sends one back, where `block` is the requesting block and `output` is a string:

```python
messages.append({
    "role": "user",
    "content": [
        {"type": "tool_result", "tool_use_id": block.id, "content": output}
    ],
})
```